**Q: Our Claude Code self-hosted Agent Proxy VM reaches the internet through a corporate egress proxy, set in the systemd unit. How should I give `claude self-hosted-agent-proxy doctor` those values? Prefix them on the command?**

Keep them off the command line, because an egress proxy URL can contain a password. When the unit sets `HTTPS_PROXY` or `NO_PROXY`, set the same values under `env` in the proxy account's `~/.claude/settings.json`, which `doctor` reads.

Write the values in your own terminal, and keep that settings file readable only by the proxy's account. Then run `doctor` as the proxy's account, by the full path of its `claude`.